**Building the tool-result clearing edit from three numbers (Go, beta)**

A Go agent that calls the Claude API keeps its tuning values in one place and turns them into a context edit at startup. The edit is `BetaClearToolUses20250919EditParam`, the Anthropic Go SDK's beta edit for clearing old tool results. It has three configuration fields, and the SDK wants them in two different shapes.

`Keep` and `ClearAtLeast` are the simple pair. Each takes a plain struct with a `Value`: `BetaToolUsesKeepParam` for the first and `BetaInputTokensClearAtLeastParam` for the second. No union surrounds them.

`Trigger` needs an extra layer because it is a union, a struct whose variant is picked by an `Of...` field. An input-token trigger is a pointer to `BetaInputTokensTriggerParam`, placed in the `OfInputTokens` field of `BetaClearToolUses20250919EditTriggerUnionParam`.

```go
edit := &anthropic.BetaClearToolUses20250919EditParam{
    Trigger: anthropic.BetaClearToolUses20250919EditTriggerUnionParam{
        OfInputTokens: &anthropic.BetaInputTokensTriggerParam{Value: 30000},
    },
    Keep:         anthropic.BetaToolUsesKeepParam{Value: 3},
    ClearAtLeast: anthropic.BetaInputTokensClearAtLeastParam{Value: 5000},
}

params := anthropic.BetaMessageNewParams{
    Model:     "claude-opus-5-6",
    MaxTokens: 16000,
    Betas:     []anthropic.AnthropicBeta{anthropic.AnthropicBetaContextManagement2025_06_27},
    ContextManagement: anthropic.BetaContextManagementConfigParam{
        Edits: []anthropic.BetaContextManagementConfigEditUnionParam{
            {OfClearToolUses20250919: edit},
        },
    },
    Messages: []anthropic.BetaMessageParam{ /* ... */ },
}

resp, err := client.Beta.Messages.New(ctx, params)
```

The values 30000, 3 and 5000 are example settings. The edit is enabled by the beta `anthropic.AnthropicBetaContextManagement2025_06_27`, and `compact-2026-01-12`, which belongs to compaction, is not a substitute for it.